**`base64.standard_b64encode` for Claude vision requests in Python**

`base64.standard_b64encode`, from Python's `base64` module, encodes the bytes of a local image for use in a Claude Messages API base64 image block. The file is opened in binary mode (`"rb"`), its contents are encoded, and `.decode("utf-8")` turns the result into a string. That string becomes the `data` value in the block's `source`.

```python
import base64

with open("image.png", "rb") as f:
    image_data = base64.standard_b64encode(f.read()).decode("utf-8")
```